Four requests land on the agent behind a theater company's production tool: compare lighting vendors across six websites, digest three decades of stage notes, cover both costume costing and rehearsal scheduling, and change one call time. The developer wonders which deserve helpers.

Multiagent sessions in Claude Managed Agents (beta header `managed-agents-2026-04-01`) let a coordinator agent delegate to subagents, each in its own thread with a fresh context window.

- **Vendor comparison:** a good fit, because research across sources runs in parallel.
- **Stage notes:** a good fit, because only each subagent's report comes back and the coordinator's context stays small.
- **Costing and scheduling:** a good fit for specialists with narrow prompts and tool sets, rather than one agent carrying every tool.
- **The call time:** a poor fit. Every delegation costs a round-trip and a re-briefing, which a small single-step task does not repay.

The coordinator's `system` prompt should state what is too small to delegate.